**Can Claude Cowork run my briefing and wrap automatically so I don't have to type the commands?**

Yes, with a scheduled task. Either ask Claude to set one up or open Scheduled in the sidebar. Your customized `/start` (morning briefing) and `/update` (evening wrap) skills then run on their own at the start and end of each workday. A request looks like this:

```
Set up a scheduled task: run /start every weekday at 8:00am and /update every weekday at 6:00pm, both writing to Daily/<today>.md.
```

In the "Daily bookends" example, the resulting task runs against Calendar, Slack and Gmail and appends both outputs to that day's file in the Daily folder, so the briefing is waiting when you sit down.